Your `model_id_prefix` is worth comparing with a newer model's inference profile IDs on Amazon Bedrock. On a self-hosted Claude Managed Agents server that uses the `bedrock` provider, a model with no inference profile whose ID starts with that prefix is one example of Amazon Bedrock listing the model under another ID. The server may then not find the model, and saving an agent fails with `model is not supported`. Map the model ID to fix it.